Away from a computer, you can still edit a doc, deck or design that Claude made, using the Claude mobile app. You can begin new work there too. The mobile app is one of four starting points for a Claude artifact, meaning work Claude builds and keeps on its own page, and the other three are the web, the desktop app and Claude Code.